Copy that mentions rivals or a market category depends on a few prior choices. A brand picks its preferred framing for the product category, chooses whether competitors are named or described generically, identifies terms coined by competitors that it should avoid, and sets its preferred differentiation language. Those four choices are the competitor and category terms listed in the terminology management guidance of brand-review, a skill in the marketing plugin of Anthropic's knowledge-work-plugins repository.